An escape-room chain wants hundreds of puzzle storylines drafted before its autumn season, and the owner asks the developer for three quotes on the bulk job. The drafts can arrive whenever they are ready, so the Message Batches API rates apply. They are stated per MTok, or million tokens.

Claude Fable 5.2 costs $4 / MTok input and $20 / MTok output in batches, which is twice the Claude Opus 5.6 batch price of $2 / MTok input and $10 / MTok output. Claude Fable 5.1 and Claude Fable 5 sit higher, at $5 / MTok input and $25 / MTok output.

Assuming 3 million input tokens and 1 million output tokens, the quotes are $32 for Claude Fable 5.2, $16 for Claude Opus 5.6, and $40 for either Claude Fable 5.1 or Claude Fable 5.